**Q: I spotted something called `setup-zoom-websockets` in Anthropic's knowledge-work-plugins repo. What is it, and when would Claude reach for it?**

It is a reference skill in the Zoom plugin for Claude, a partner-built plugin kept in Anthropic's knowledge-work-plugins GitHub repository at `partner-built/zoom-plugin/skills/websockets/SKILL.md`. It is invoked as `/setup-zoom-websockets`. The skill covers Zoom WebSockets, which deliver Zoom events over a persistent connection. Its description says to use it after routing to a low-latency event workflow, in cases where persistent connections, faster event delivery or security constraints make WebSockets preferable to webhooks, the HTTP-based alternative in which Zoom posts events to an endpoint you run.